**How to find, download and manage Zoom Phone call recordings**

The partner-built Zoom plugin in the anthropics/knowledge-work-plugins repository keeps an inventory of Zoom Phone API endpoints in `skills/rest-api/references/phone.md`. All paths below are relative to the base URL `https://api.zoom.us/v2`, and each name in parentheses is the operation ID.

**Step 1: Retrieve the recordings.** Three operations do this, so pick the one that matches what you have.

- To get call recordings without naming a user or a call in the path, use `GET /phone/recordings` (`getPhoneRecordings`).
- With a user ID, use `GET /phone/users/{userId}/recordings` (`phoneUserRecordings`) to get that user's recordings.
- With a call ID, use `GET /phone/call_logs/{id}/recordings` (`getPhoneRecordingsByCallIdOrCallLogId`).

**Step 2: Download the recording or its transcript.** These are separate endpoints, and they take different identifiers. The recording comes from `GET /phone/recording/download/{fileId}` (`phoneDownloadRecordingFile`). The transcript comes from `GET /phone/recording_transcript/download/{recordingId}` (`phoneDownloadRecordingTranscript`).

**Step 3: Change or remove a recording.** An individual recording is managed by its `recordingId`. `PATCH /phone/recordings/{recordingId}` (`UpdateAutoDeleteField`) updates the auto delete field, `PUT /phone/recordings/{recordingId}/status` (`UpdateRecordingStatus`) updates the status, and `DELETE /phone/recordings/{recordingId}` (`deleteCallRecording`) deletes the recording.

**Step 4: Go to the Reports tag for charges and logs.** Usage reports sit apart from the Recordings tag, in four GET operations. Call charges come from `/phone/reports/call_charges` (`GetCallChargesUsageReport`), fax charges from `/phone/reports/fax_charges` (`Getfaxchargesusagereport`), SMS/MMS charges from `/phone/reports/sms_charges` (`GetSMSChargesUsageReport`), and operation logs from `/phone/reports/operationlogs` (`getPSOperationLogs`).

Scope names are defined per operation, so check the Zoom API Hub operation page for the exact scopes before implementing any of these calls.